Lucía designs the progress panel for a desktop assistant that connects to MCP servers. Her mockup has only three badges, "running", "done" and "error", and a job waiting on the user's answer looks as if it has frozen.

She needs the full status list from SEP-1686 (Tasks, created 2025-10-20), the historical record of the experimental tasks feature in the `2025-11-25` Model Context Protocol specification. It defines seven statuses:

- `submitted`: received and queued for execution
- `working`: currently being processed
- `input_required`: waiting on additional input from the requestor (the party that sent the request)
- `completed`: succeeded, with results available
- `failed`: the task lifecycle itself hit an error
- `cancelled`: cancelled before completion
- `unknown`: a terminal fallback when the actual state cannot be determined

The apparently frozen job deserves an `input_required` badge. In the draft specification, tasks live in the `io.modelcontextprotocol/tasks` extension (SEP-2663).